**Comparison: the /ship Command in Claude Code and Claude Ship**

Anthropic offers two ways to have Claude work on getting a change ready to merge. One is a command that an individual developer runs, and the other is a product that an admin turns on.

| | /ship in Claude Code | Claude Ship |
|---|---|---|
| Host product's role | Claude Code helps a developer write code | Works after a pull request opens |
| Who starts it | A developer, with no admin role needed | An admin turns it on |
| Scope | A change the developer has made | The repos where it is enabled |

Running `/ship` on a change has Claude review it and work on feedback and failing checks. The developer's permissions and the repository's branch rules determine what can merge. When a team wants this work under one policy, an admin can turn on Claude Ship. Claude Code is not a prerequisite for Claude Ship.

Claude Ship has three agents, named Code Review, PR Steward and Claude Approvals, and the last two need a deliberate step before they do anything. PR Steward, the beta agent that works on fixes, remains off until an admin switches it on. Claude Approvals, the beta agent that applies a team's approval policy, runs only on repos that contain a policy file.

Eligibility for Claude Ship is limited. It is in beta for Claude Team and Enterprise customers who use GitHub. Organizations with Zero Data Retention, the HIPAA configuration or customer-managed encryption keys cannot use it.